The fast decision tree in the Zoom plugin's Meeting SDK React Native runbook, written for Claude, maps symptoms to likely causes. Its first branch reads: "401/signature errors -> backend signature claims/time skew/app credentials mismatch." A React Native app that embeds the Zoom Meeting SDK and hits a 401 or a signature error should therefore be checked for those three problems.